**Reply to a teammate: planning a chart-reading agent with Claude**

You asked which models can read charts and whether the agent's many images will cause trouble on the Claude API or Amazon Bedrock.

On models, vision (image input) is supported by these Claude models. The Mythos family has `claude-mythos-5-2`, `claude-mythos-5-1`, `claude-mythos-5` and `claude-mythos-preview`. Fable has `claude-fable-5-2`, `claude-fable-5-1` and `claude-fable-5`. Opus covers `claude-opus-5-6`, `claude-opus-5-5`, `claude-opus-5`, `claude-opus-4-8`, `claude-opus-4-7`, `claude-opus-4-6` and `claude-opus-4-5-20251101`. For Sonnet there are `claude-sonnet-5-6`, `claude-sonnet-5-5`, `claude-sonnet-5` and `claude-sonnet-4-6`, and for Haiku `claude-haiku-5-5` and `claude-haiku-4-5-20251001`.

On image volume, the thing to plan for is history. An agent resends the whole conversation with each request. When charts are base64-encoded, meaning their bytes are embedded in the request body, every earlier chart is included again on every turn. Request size and latency can climb significantly as the run gets longer.

The Claude API has a remedy. Upload each chart to the Files API and refer to it by the `file_id` that the upload returns. The payload then stays small no matter how many charts collect in the history, which fits agentic and multi-turn work better than base64 does.

That remedy does not exist on Amazon Bedrock. Vision is stable on both Amazon Bedrock and Amazon Bedrock (bedrock-runtime), subject to three restrictions:

1. Image sources must be base64.
2. Each image may be at most 5 MB, measured base64-encoded.
3. The total request size is lower.

On Bedrock, then, the resent image bytes meet a lower request ceiling. Claude Models on Google Cloud (Google managed) likewise takes only base64 sources, so `file_id` references are unavailable there too.